The output of `/author-commerce-evals` is an eval suite with three parts: a runner, the first cases written against your own catalog, and a replay gate for CI. The command comes from the Claude Code plugin that ships with Claude for commerce, an open-source blueprint for shopping and merchant agents built on Claude. Within the plugin's path from nothing to a tested agent, it supplies the testing setup, next to `/scaffold-commerce-agent`, `/add-commerce-flow`, and `/review-commerce-agent`.